**One effort constant for the whole agent tree**

Changing a single value adjusts the effort of both the orchestrating agent and its parallel helpers in Anthropic's orchestration mode example, written with the Claude API Python SDK. Helpers, called subagents, have no setting of their own; they run at the main loop's level, `xhigh` as shipped. Every helper turn is streamed through `client.messages.stream` with `max_tokens=64000`, and the loop obtains the finished message by calling `stream.get_final_message()`. The shared value is the `EFFORT` constant, sent without any beta header as:

```python
output_config={"effort": EFFORT},
```